Samir runs a deployment bot that posts an approval card to his team's chat whenever the agent asks permission to use a tool. After a network drop, the same card sometimes appears twice.

This is expected redelivery in the TypeScript Agent SDK. A successful `initialize` response carries a `pending_permission_requests` array of permission requests that the Claude Code process has issued and not yet resolved. The SDK reads that array itself and dispatches each entry to the app's `canUseTool` callback. It is the same redelivery that `reinitialize()` triggers after a transport gap.

An entry can repeat a request the callback already received before the connection dropped. Samir therefore has to handle repeated request IDs idempotently: when a request he has already seen arrives again, his bot reuses the existing card rather than posting a new one.